Subscribers on four kinds of Claude plan, namely Pro, Max, Team, and seat-based Enterprise, received higher five-hour usage limits, which are the caps on usage measured over five hours. Anthropic announced that these limits were "now higher" as part of the release of Claude Opus 5.5, the first model in the Claude 5.5 family. The Enterprise part of the change carries the qualifier "seat-based".